# Code review: proxy settings for a cloud-hosted Claude Code agent

**The change.** The author wants all of the agent's outbound requests to be validated and given credentials by a proxy. The startup script sets one variable:

```bash
export ANTHROPIC_BASE_URL="http://localhost:8080"
```

**Comment 1: this line does less than the description claims.** `ANTHROPIC_BASE_URL` redirects only sampling API requests. For those it works well: Claude Code and the Agent SDK send them to the proxy rather than to the Claude API, and the proxy gets plaintext HTTP that it can inspect, modify and give credentials before forwarding to the real API. Other traffic isn't covered.

**Comment 2: add the system-wide variables for the rest.**

```bash
export HTTP_PROXY="http://localhost:8080"
export HTTPS_PROXY="http://localhost:8080"
```

These make Claude Code and the Agent SDK route HTTP traffic through the proxy. Two limits apply. HTTPS becomes an encrypted CONNECT tunnel whose contents the proxy can't view or alter unless it performs TLS interception. Also, not all programs respect these variables.

**Comment 3: check that `localhost` leads somewhere.** If the container runs with `--network none` and reaches a host proxy through a mounted Unix socket, port 8080 inside the container has to be relayed to that socket.

**Comment 4: confirm the proxy's duties.** In a secured cloud deployment the proxy validates requests, enforces domain allowlists, injects credentials and forwards to external APIs. Envoy with the `credential_injector` filter is one way to do this. Please turn on logging of all traffic at the proxy for audit.

**Comment 5: review the service account.** Give it minimal IAM permissions, and route sensitive access through the proxy where possible.